Session transcripts in Claude Managed Agents (beta) persist until you delete them. The reason is that a session, an agent instance within an environment, is a stateful resource. Managed Agents is not eligible for zero data retention (ZDR), and a single exception applies: self-hosted Managed Agents under Legacy ZDR. Outside that case, ZDR eligibility does not cover the feature.